**Q: Where do I revoke an MCP tunnel token in Claude Enterprise? Can't find the button.**

Revocation is on the tunnel's own page in claude.ai. An Owner or Primary Owner of the Claude Enterprise organization goes to **Organization settings > Tunnels** (https://claude.ai/admin-settings/tunnels) and opens the tunnel from there. Each connect token and each certificate authority (CA) has a three-dot menu, and **Revoke** is inside that menu.

If you hold neither role, ask an Owner or Primary Owner to do it. For a planned replacement, deploy the new token or CA before the Owner revokes the old one. A tunnel can hold more than one of each, so the old and new credentials can exist together.